**Q: My MCP server asks the client for an LLM completion partway through a tool call. Can I test that in the terminal Inspector, or do I need the web one?**

You can test it in the terminal. The MCP Inspector TUI, the Inspector's terminal interface started with `--tui`, advertises the `sampling` capability, so your server may send it sampling requests. It advertises both elicitation modes as well, `form` and `url`, which servers use to ask the user for input.

When a server request arrives while a call is in flight, the TUI opens a full-screen dialog for it. Requests are presented one at a time, so if your tool sends several, you work through the dialogs individually.

```bash
npx @modelcontextprotocol/inspector --tui node build/index.js
```